**Two jobs, one toolset: a side-by-side comparison for Claude Managed Agents in Ruby**

Consider two agents built with the Ruby SDK's `client.beta.agents.create`. The first is a general coding helper that a scheduler runs with no one present. The second is described as "look up published release notes online and summarize them", and an engineer watches it work. Both start from this entry in `tools`:

```ruby
{
  type: "agent_toolset_20260401",
  default_config: {permission_policy: {type: "auto"}},
  configs: [
    {name: "web_fetch", enabled: false},
    {name: "web_search", enabled: false}
  ]
}
```

*Web access differs.* The `configs` array switches `web_fetch` and `web_search` off by name. The coding helper is general-purpose, so both stay false, and its user is told how to switch them on. The release-notes job needs the web as described, which is the condition for setting `enabled` to true.

*The policy is the same.* `default_config` applies the `auto` permission policy to the toolset. Under it, a tool call can pause until it receives approval, so each program needs a loop over the session's event stream that responds.

*The answers differ.* A paused call shows `event.evaluated_permission == :ask`, and the loop replies with a confirmation event:

```ruby
client.beta.sessions.events.send_(
  session.id,
  events: [{
    type: "user.tool_confirmation",
    tool_use_id: event.id,
    result: approve(event) ? "allow" : "deny"
  }]
)
```

`approve` is a method the developer writes. For the watched job it can ask the engineer or apply the developer's own rule. For the scheduled job it returns false, producing `deny`. In neither program may it approve every paused call.